**Checking on a Claude Code session while Claude is still answering**

You can look at status, background work or usage in the middle of a response without disturbing it, because Claude Code executes commands such as `/status`, `/tasks` and `/usage` at once. The general rule is different: a command sent during a response waits in a queue until the turn ends. Dialogs like `/help` and `/theme` skip the wait too, provided you use fullscreen rendering on v2.1.234 or later; versions earlier than that held them back until the turn was over.